**Can user text be masked before measuring lost reasoning?**

Masking names or messages in recorded requests alters their bytes, and bytes are what the preserved-thinking check compares when a `thinking` block returns to a model such as Claude Haiku 5.5. The recordings must stay as the end users' real conversations, so protection comes from handling. They stay out of the repository or are ignored by version control, neither they nor an eval set built from them gets committed, scripts run only on a machine allowed to hold the data, and deletion follows the work. These rules cover all preserved-thinking captures.